LinkedIn takes 1200×627, no hashtags and a caption reframed to the business outcome. Facebook feed takes 1200×630, an unchanged message and 2 hashtags. A Story or Reels cover is 1080×1920 with one short line plus a sticker prompt, while a newsletter block is 600×400 and acts as a section header without its own call to action. All four derive from one 1080×1080 square feed post. A carousel's first slide may run alone at 1080×1080 if it makes sense without slides 2 and later. These rules form the repurposing matrix of the social-content-engine skill in Anthropic's Small Business plugin.